After a month of trying out code in throwaway cloud environments, the technical lead of a small research group is ready for more. He wants to deploy an assistant, run a large set of tasks in bulk and give his programs a common place for files. He wonders whether the skill he used for experiments stops there.

It does not. The blaxel-sdk skill in the Blaxel plugin, which is listed in the Claude plugin marketplace, is meant for creating cloud sandboxes (microVMs), but its listing says that it also covers deploying AI agents, MCP servers, batch jobs and Agent Drives. The listing describes Agent Drives as shared filesystems. His assistant corresponds to an AI agent, his bulk tasks to batch jobs and his common file space to an Agent Drive, so blaxel-sdk covers all three deployments as well as the sandboxes.